**Q: I'm tuning prompts for a Claude app that does several kinds of analysis. Is there a structure that lets me work on one piece at a time?**

A parallelization workflow gives you that. The pattern splits a complex task into specialized sub-tasks, runs them simultaneously, and aggregates their results in a final Claude request. Optimization becomes easier because the prompt for each sub-task can be improved and tested independently. Suppose your app recommends a material for an uploaded part and has one request per material type. If the polymer evaluation needs better criteria, you can revise and test the polymer prompt on its own, separately from the prompts for metal, ceramic, or composite.